**TypeScript snippet for a browser call I didn't run**

*TS, manual loop, browser toolset. A call failed. What do I push for the ones after it?*

Push an error result built from the skipped call, without invoking the driver:

```typescript
const NOT_EXECUTED = "Not executed: an earlier action in this turn failed.";

results.push({
  type: "tool_result",
  tool_use_id: call.id,
  toolset_name: call.toolset_name,
  content: NOT_EXECUTED,
  is_error: true
});
```

Here `call` is the `tool_use` block being skipped and `results` is the turn's array of tool results. Keep the sentence exactly as written, because the browser use tool requires that text. Both `tool_use_id` and `toolset_name` come from the call. Repeat the push for every call that follows the first failure in the turn. The browser toolset is a beta feature of the Anthropic TypeScript SDK.